**I switched my environment to `unrestricted` but still want web search kept to a few sites. Where does that setting go in Managed Agents?**

It goes on the tool rather than the environment. In Claude Managed Agents (beta), `unrestricted` networking puts no limit on the `web_search` and `web_fetch` tools, and self-hosted environments don't limit them either. The environment setting that does filter them is `allowed_hosts` under `limited` networking in a cloud environment. To narrow these tools further, find the tool's entry in the agent toolset and set `allowed_domains` or `blocked_domains` there. For keeping search to a handful of sites, `allowed_domains` on the `web_search` entry is the field you want.